While writing a script that pulls Zoom meeting recaps, Kenji notices that one meeting's identifier begins with a slash. He wonders how it should go into the request URL.

The Zoom plugin's AI Companion Integration guide, in Anthropic's `knowledge-work-plugins` repository, addresses this for the meeting summary endpoint, `GET /v2/meetings/{meetingUUID}/meeting_summary`. A meeting UUID that starts with `/` must be URL-encoded twice. The guide's JavaScript example checks the first character and encodes every other UUID once:

```javascript
const encodedUUID = meetingUUID.startsWith('/') 
  ? encodeURIComponent(encodeURIComponent(meetingUUID))
  : encodeURIComponent(meetingUUID);
```

Kenji places `encodedUUID` in the path, as in `https://api.zoom.us/v2/meetings/${encodedUUID}/meeting_summary`. His slash-prefixed identifier goes through `encodeURIComponent` two times, and identifiers that begin with any other character go through it once.